Stopping Anthropic's computer-use-best-practices agent (claude-quickstarts repository) in the middle of a task takes one keystroke: Ctrl-C works at any moment and interrupts the turn in progress. The user then lands at the same place the session reaches on its own when the model makes no further tool calls and the loop stops repeating. From there, typing a message continues with a follow-up and submitting a blank line quits. That input point is the `you >` prompt.